**Should the Claude logo turn white on the dark button?**

*I usually invert logos for dark backgrounds, so I was going to match it to the text color.*

Keep it as it is. On the Claude Platform OAuth (beta) sign-in and Linked billing buttons, the Claude logo is `#D97757` whether you use the light or the dark version. The background, hover background, text and border colors differ between the two, but the logo doesn't.

Anthropic's button CSS sets that color directly, outside the variables that `claude-button-dark` changes:

```css
.claude-button path {
  fill: #D97757;
  stroke: none;
}
```

The `claude-logo.svg` file, meant for buttons built without HTML, carries the same `fill="#D97757"`. Colors aren't among the things you may alter on the button.